A user about to start on-chain data collection (a commit) in Tres Finance should see which org the run will target. The `orgName` shown in the confirmation summary comes from the TRES MCP tool `get_viewer`, and the same call verifies that the user is authenticated. Should that call fail, Claude is instructed to report that the TRES MCP is not connected and to ask the user to connect it before going further. This check is Step 1 of the tres-data-collection-commit skill in the TRES Finance plugin for Claude Code.